The general availability of Claude's centralized management, which sets a parent organization above a company's Claude organizations, brought a restriction on Compliance API keys. Admins of individual organizations can no longer create keys that work across every organization. The restriction holds even if the company hasn't enrolled in centralized management.